# Decision guide: which credential should Claude Code use?

Match your situation to a credential, then check its rank, because Claude Code uses only one when several are present. Rank 1 wins.

| Your situation | Credential | Rank |
| :- | :- | :- |
| You use a cloud provider | Provider credentials | 1 |
| An LLM gateway or proxy expects bearer tokens instead of Anthropic API keys | `ANTHROPIC_AUTH_TOKEN`, sent as `Authorization: Bearer` | 2 |
| You call the Anthropic API directly with a Claude Console key | `ANTHROPIC_API_KEY`, sent as `X-Api-Key` | 3 |
| Credentials are dynamic or rotate, like short-lived tokens from a vault | Output of the script set in `apiKeyHelper` | 4 |
| A CI pipeline or script has no browser login | `CLAUDE_CODE_OAUTH_TOKEN`, a long-lived token from `claude setup-token` | 5 |
| You use the `ant` CLI or Workload Identity Federation | Anthropic profile and federation credentials | 6 |
| You have a Claude Pro, Max, Ultra, Team, or Enterprise plan | Subscription OAuth from `/login`, the default | 7 |

Several exceptions change the ranking:

- A profile written by `ant auth login` holds rank 6 only when `ANTHROPIC_PROFILE` names it. Otherwise it falls below `/login`.
- Running `/login` while `CLAUDE_CODE_OAUTH_TOKEN` is set moves the current session to the new login. New sessions keep that login only after you delete the variable from your shell profile and from settings files that can set it, such as user settings.
- If your organization has you sign in to its LLM gateway with a company account, that sign-in takes the place of ranks 2 through 7.
- While you are signed in to a Claude apps gateway, its token replaces the whole table for model requests.